claude.ai is where two gaps of a Claude Tag API audit get filled. It is the place to check for Claude Tag Bundles, named sets of access such as connectors and repositories, that are attached to anything other than a Slack channel or workspace; examples are the Slack defaults (organization-wide values) and a rule that covers many channels. It is also the place to check Enterprise Grid workspaces that aren't set up. The Claude Tag API itself is in beta and open only to Claude Enterprise organizations.